**I copied my `members.add` call for a Claude Enterprise group and changed it to `members.remove` in the Python SDK. Are the arguments the same?**

They are reversed, so a straight copy needs editing. For `members.add`, the group ID is positional and `user_id` is a keyword. For `members.remove`, the user ID is positional and the group goes in the `rbac_group_id` keyword:

```python
client = anthropic.Anthropic()

client.beta.organization.rbac_groups.members.add(
    "rbac_group_01UvWxYzAbCdEfGhIjKlMn", user_id="user_01AbCdEfGhIjKlMnOpQrSt"
)

client.beta.organization.rbac_groups.members.remove(
    "user_01AbCdEfGhIjKlMnOpQrSt", rbac_group_id="rbac_group_01UvWxYzAbCdEfGhIjKlMn"
)
```

The prefixes make a quick check: the first argument starts with `rbac_group_` for an add and with `user_` for a remove. Both Admin API calls require an Enterprise Admin API key with the `write:rbac_groups` scope.